A municipal permit portal has a Python backend that copies an agent's review activity into each application's timeline. The developer wants one function that returns a complete, duplicate-free sequence of events, whether this is the first connection or the fifth.

Claude Managed Agents doesn't replay missed events on its live session stream, so the function has to combine that stream with the stored history. With the Python SDK, this consolidation pattern is a short generator:

```python
def connect_with_consolidation(client, session_id):
    stream = client.beta.sessions.events.stream(session_id=session_id)
    history = client.beta.sessions.events.list(session_id=session_id)

    seen = set()
    for ev in history:
        if not ev.processed_at:
            continue
        seen.add(ev.id)
        yield ev
    for ev in stream:
        if ev.id not in seen:
            seen.add(ev.id)
            yield ev
```

The stream opens before the history is requested. History is yielded first, and `seen` filters repeats out of the live feed. Entries lacking `processed_at` are still queued, so they're skipped until the stream sends them.